# Briefing: DoorDash's Chartered AI Teams

**Setting.** In an "Office Hours with Boris Cherny" conversation, DoorDash co-founder Andy Fang described how the company was trying to convert widespread Claude adoption into shorter projects. Cherny is the creator of Claude Code at Anthropic.

**The target.** Fang's words were: "The challenge I've posed to the entire team is like, try to get projects done in 3 to 5x less time." At the time of the conversation, DoorDash was handpicking a couple of teams to take this charter and dive deep. Fang framed it as a stretch goal run in a blameless way. The aim was to maximize effort and also to maximize learnings about what caused friction and which hurdles teams faced.

**Results reported.** According to Fang, DoorDash had used AI to shave more than half off the timelines of some massive products it was trying to launch, pulling launch dates in significantly. The company looks for such pockets of success, asks what made them work, and gets the people involved to publish written artifacts so others can see what happened.

**Leadership backing.** The small chartered teams receive executive, VP-level sponsorship on their workstream. Fang leans in directly, or he asks executives from engineering or adjacent functions to do so. The purpose, he said, is for teams to feel safe experimenting and to know that senior leadership supports whatever they need to do to get unblocked.

**Open question.** Scaling the approach was unsolved; Fang said DoorDash was still trying to figure it out. His ideal was that, as success examples crop up, their written artifacts go to various leaders, and people then try the practices organically.